**How to keep MCP Apps working when the MCP Inspector sits behind a TLS reverse proxy**

MCP Apps are tools that carry UI. The MCP Inspector web client renders them from listeners separate from its own UI, so proxying the web port alone is not enough.

1. **List the listeners.** The web UI runs on `6274`. The Apps sandbox defaults to `6275` and is changed with `MCP_SANDBOX_PORT`. A third listener, the app origin, defaults to `6278` (`MCP_APP_ORIGIN_PORT`) and serves the document of any app whose UI resource declares `_meta.ui.domain`. Expose or forward both along with the web port.

2. **Expect mixed content.** The default sandbox URL is plain `http` on the bind address, and an `https://` Inspector page blocks such a frame. Switching from the proxy to `INSPECTOR_TLS_KEY_PATH` and `INSPECTOR_TLS_CERT_PATH` does not help, since those cover only the UI listener.

3. **Give the Inspector the public addresses.** Each variable takes the `https://` address at which the browser reaches that listener:

```bash
MCP_SANDBOX_FULL_ADDRESS=https://sandbox.example.com \
MCP_APP_ORIGIN_FULL_ADDRESS=https://apps.example.com \
npx @modelcontextprotocol/inspector
```

   Neither address may share an origin with the Inspector UI. One that does is ignored, and a warning is issued.

4. **Account for the `Host` check.** Ahead of every route, including `GET /`, the Inspector answers `403` to an unrecognized `Host` header. It recognizes `localhost`, `*.localhost` names, IPv4 and bracketed IPv6 literals, the bind host, hostnames of `ALLOWED_ORIGINS` entries, and entries of `MCP_INSPECTOR_ALLOWED_HOSTS`, without comparing the port. If requests arrive under the proxy's public hostname, that name has to match one of these. Whoever can load the page under an allowed hostname also receives its API token, so add hostnames deliberately.